Two paths and two HTTP methods cover making, listing, reading and changing environments in Claude Managed Agents (beta). A new environment comes from `POST /v1/environments`, the CreateEnvironment operation, and a `GET` on that path lists environments as ListEnvironments. Once an `environment_id` is known, `GET /v1/environments/{environment_id}` reads its details (GetEnvironment) and `POST /v1/environments/{environment_id}` applies changes (UpdateEnvironment). These requests need the `anthropic-beta: managed-agents-2026-04-01` header.